The only copy of the lost folder that a bakery chain's developer could find came from backup, and she wants the ingredient-ordering assistant running before the morning shift. Her plan is to unpack the files and bring the containers up at once.

For a Claude Enterprise MCP tunnel on Docker Compose, a step is missing from that plan. The server certificate inside a restored `data/` can be expired by the time it comes back. The order for restoring a current backup is:

1. Restore `data/` with the same owner and mode that it had.
2. Update the server certificate.
3. Create both containers again.

How she updates it depends on the first case that matches: copy in the current certificate if it is her own server certificate, copy it from the first host on an added host, or run the renewal command on the first host.